**Why a `user_prompt` event can read `<REDACTED>` in Claude Desktop on 3P**

Some prompts in a conversation aren't typed by a person. Claude Code delivers a finished background agent's final response to the conversation in the form of a prompt, so the OpenTelemetry export of Claude Desktop on third-party (3P) records it as a `user_prompt` event. Its text is replaced with `<REDACTED>`, on the event and on the matching trace span if beta traces are enabled, when `OTEL_LOG_ASSISTANT_RESPONSES` is `0` in Claude Code's managed settings. On versions older than Claude Desktop 5.11492.5, the agent's text can still reach your collector in both places despite that setting.